**Q: I read that an elapsed-time clock roughly halves agent time. Does that carry over to research-level physics?**

It didn't in Anthropic's September 24, 2026 runs. The technique adds a "time matters" sentence to the task and a clock such as `[elapsed 252s]` before every request. With Claude Opus 5.5 at `medium` effort on an internal set of 70 problems adapted from CritPt, the single agent's typical problem took 7% less time and cost 4% less. Its score fell 3.0 points out of 100 (95% interval 0.4 to 5.6 lower). For the agent team, typical time moved 3% or less and the score didn't change clearly. Grading used reference solutions that aren't public, so the scores can't be compared with published results.